A helper function that builds the `thinking` object for Claude Messages API requests has to branch on the chosen type. For no thinking (`"disabled"`) or no up-front thinking (`"between_tools"`), it should emit `type` and nothing else. For adaptive thinking, it may add `display` and `block_binding`. For deprecated extended thinking (`"enabled"`), those same two fields are allowed and `budget_tokens` must be present. Whenever the helper uses the preserved thinking field `block_binding`, the request also needs a beta, named `thinking-binding-controls-2026-08-01`.